**Q: Show me how an Agent Skill teaches a commit format. Is one sample enough?**

Give several input/output pairs, then end with a one-line style rule. Each input describes a change in plain language, and each output is the complete message, with the header plus a body. Pairs covering different kinds of change, such as a feature, a fix, and a chore, show the range.

````markdown
Input: Added user authentication with JWT tokens
Output:
```
feat(auth): implement JWT-based authentication

Add login endpoint and token validation middleware
```

Input: Fixed bug where dates displayed incorrectly in reports
Output:
```
fix(reports): correct date formatting in timezone conversion

Use UTC timestamps consistently across report generation
```

Follow this style: type(scope): brief description, then detailed explanation.
````